**Forecasting script time for a bus-timetable optimizer**

A school-transport company has Claude run scripts that test route schedules, with no online lookups. The developer needs a monthly forecast.

When a Claude API request includes neither `web_search_20260209` nor `web_fetch_20260209` (nor later versions), the code execution tool is billed by execution time, tracked separately from tokens:

- Execution time has a 5-minute minimum.
- Each organization gets 1,550 free hours per month.
- Beyond that, the price is $0.05 USD per hour, per container.

At 2,000 hours in a month, 450 are billable, which comes to $22.50 plus token costs.

One habit can inflate the hours. If the app includes the stops file with a question like "When does term start?", execution time is billed even when Claude never calls the tool, because files in the request are preloaded onto the container.